A `rate_limit_id`, such as `rlt_01NwFawrTvAijwqn8AjKVBPS`, identifies the rate limit group whose workspace limits an update changes in Claude's Rate Limits API (Admin API). It can be read in two places: as `id` on the group's entry from the organization rate limits endpoint, or as `rate_limit_id` on the group's entry from the workspace list endpoint. When the workspace has no override on a group yet, adding `include_inherited=true` to the workspace list returns the groups whose limits can be set. Updating workspace limits isn't available on Claude Platform on AWS.